Omar runs operations for an events company. He gave Claude a standing job in a Slack channel shared with a catering vendor, pulling headcounts through the company's gateway. The job gets turned away at sign-in, though he attached everything to that exact channel.

The job is a Claude Tag routine, and the gateway is a federated connection, which Claude reaches with an identity token. In Slack Connect (a channel shared with another company), or in a channel with a guest under the **Channel only** setting, a routine can be refused an identity token even when the bundle holding the connection is attached directly to the channel.

The fix is to move the routine. Omar should set it up in a channel that has no guests and isn't shared, and attach the gateway's bundle directly to that channel.